**Two questions about a run, two sets of events**

What state is the run in, and how much of it is complete? For a workflow run (one execution of an agent-written workflow) in Claude Managed Agents (beta), separate events answer each question. Progress comes from `workflow_run.phase_started` and `workflow_run.phase_ended`. When the history holds no status event for a run, it hasn't begun running. If the session was interrupted, treat a running state with care, since the run could be paused. State itself is read from `workflow_run.created`, `workflow_run.status_running`, `workflow_run.status_idle` and `workflow_run.status_ended`.